The only lawyer at a small robotics firm has no patent database hooked up, and he hopes Claude can simply list the patents likely to block a new gripper. The `fto-triage` skill in Anthropic's ip-legal plugin (claude-for-legal repository) rules that out. When neither Solve Intelligence nor a patent-research MCP connector is available, the skill tells Claude to say so explicitly. Its instruction reads: "Do not infer patents from model knowledge and present them as search results."

The output instead carries a statement that begins "No patent database search was run." That statement says a structured search across the jurisdictions in scope is required before relying on the triage for any launch decision. Claude then proceeds, limiting the analysis to patents and applications that the lawyer has named or that come up in the conversation.